The `breakdown-diagnosis` skill in Anthropic's Claude for Manufacturing plugin lists in its description the kinds of request it is meant for. It should be used when someone says "the machine is down," "what's wrong with this machine," "why does this keep failing," "diagnose this," or "which machines are hurting us most." Users of the plugin do not need to memorize skill names; they describe what they need and the right skill picks it up.